**Basic credentials with a self-hosted Agent Proxy secret reference**

A Basic credential that uses a secret reference (a `secret:<id>` pointer to an entry in the proxy's secrets file) stores the password alone on the proxy's side. The username goes into the claude.ai form as plain text. It must not be empty, and it can't contain a colon or a control character. Claude Code's self-hosted Agent Proxy joins the username and password with a colon and sends `Authorization: Basic`.